**`.stream()` on the auto-pager in the Anthropic Java SDK**

`.stream()` turns the result of `autoPager()` into a Java Stream. The auto-pager is the Anthropic Java SDK object that walks paginated Claude API results item by item and loads further pages automatically. Once it is a Stream, operations such as `limit` and `forEach` apply. The example below handles no more than 50 message batches. `IO.println` follows JDK 25 style, and on earlier JDKs it is replaced with `System.out.println`.

```java
BatchListPage page = client.messages().batches().list();

page.autoPager()
    .stream()
    .limit(50)
    .forEach(batch -> IO.println(batch));
```